A moving company's quote bot looks up trucks and crews by ID. Its Python code answers only the first lookup in a response, pastes the data in as a plain sentence, and raises an exception when an ID doesn't exist.

The Claude API has a set shape for returning tool output. For each `tool_use` block in the response, build one `tool_result` block whose `tool_use_id` is that block's `id`. Collect them in a list and append the list as a single user message, after the assistant response has been appended whole.

```python
results = [
    {
        "type": "tool_result",
        "tool_use_id": block.id,
        "content": RECORDS.get(str(block.input["id"]), "Not found"),
    }
    for block in response.content
    if block.type == "tool_use"
]
messages.append({"role": "user", "content": results})
```

`RECORDS` is a dictionary from IDs to record text. As in Anthropic's inventory example, an unknown ID yields the content `"Not found"`, so that call still receives a result.